**The modernization dilemma in Anthropic's Code Modernization Playbook**

Anthropic's Code Modernization Playbook opens with a chapter titled "Modernize – or get left behind," which describes IT and engineering organizations as standing at a crossroads. The chapter puts the choice three ways. An organization can maintain its legacy systems or upgrade them. It can keep the lights on or commit scarce engineering resources to migrating its codebase to Python or Java. It can stay with a battle-tested monolith or take on the complex work of decomposing it into microservices.

In the playbook's account, leaders already know that modernization is the way forward. They postpone it because the list of features to build and stakeholders to satisfy never ends, and the short-term cost of delaying more pressing projects is all too often too steep to pay.

Postponement has its own price. The chapter argues that the consequences of declining to re-architect a stack extend past the maintenance cost of technical debt, and that the decision "represents a fundamental threat to your company's competitive advantage."

The playbook's proposed answer is agentic code modernization, meaning modernization carried out with agentic coding tools. With this approach, the playbook claims, an organization does not have to choose between modernizing its code and shipping its next feature. The term is meant broadly. Agentic code modernization, as the playbook defines it, goes beyond moving code from one language to another and amounts to a fundamental transformation in how organizations build, maintain and evolve their software systems.